`AnthropicError` is what the Claude TypeScript SDK raises from `client.messages.stream()` when the connection drops in mid-stream. The other way of streaming behaves differently. For a request made with `stream: true`, the same drop surfaces as the runtime's own error, such as `TypeError`, and that is the error the handler has to catch.